An IT administrator, Gabriel, pushed a company-wide deny rule for certain shell commands and wants proof in his v2.1.308 telemetry that this rule, and not a hook or the classifier, did the refusing.

On Claude Code v2.1.307 through v2.1.311, the `claude_code.safety_event` OpenTelemetry event shows it. `decision` is `"accept"`, `"reject"`, or `"sent_back"` when a hook blocked a result or turn end. `reason_code` gives the check's reason, such as `"rule:policySettings"`, `"mode:dontAsk"`, `"hook:PreToolUse"`, or `"classifier:auto-mode"`. A Bash command refused by a managed-settings deny rule includes these attributes:

```json
{
  "category": "managed_policy",
  "decision": "reject",
  "decision_source": "config",
  "reason_code": "rule:policySettings",
  "rule_source": "policySettings"
}
```

Gabriel can't rely on this going forward. Sessions on those versions stop sending the event at their next feature-flag refresh, if they fetch flags, and v2.1.312 and later never send it.